**`serving-ca.crt` and the Agent Proxy listener check**

`serving-ca.crt` is the certificate of the serving certificate authority (CA) created for Claude Code's self-hosted Agent Proxy (public beta). From the runners' network, the certificate on the proxy's listener must verify with this file alone. Copy it to a machine in that network and run:

```bash
timeout 10 openssl s_client -connect <proxy-host>:8443 -CAfile serving-ca.crt -verify_hostname <proxy-host> -verify_return_error -brief </dev/null
```

Success prints `Verification: OK`. If the proxy's address is an IP address, use `-verify_ip` in place of `-verify_hostname`.